Midnight UTC on May 9, 2026 is 8:00 PM on Friday, May 8 in New York, which is why the cron expression `"0 20 * * 5"` with timezone `America/New_York` produces a fire time of `"2026-05-09T00:00:00Z"`. Comparing such values with the times you intended verifies a Claude Managed Agents scheduled deployment (beta) right after creation. The listed times are exact and exclude the load-spreading jitter applied at execution. Read them from `schedule.upcoming_runs_at` in the create response.